An IT administrator worries that connecting an AI assistant to the HR system might let a junior employee reach records that are normally closed to them. The system is Darwinbox. Darwinbox's Claude marketplace listing addresses this directly: every action through the Darwinbox MCP server runs as the signed-in user, with that user's existing Darwinbox role permissions. As a result, people "only see and change what they already can in Darwinbox." A junior employee asking Claude for data gets what their own role allows, and an HR manager gets what the HR manager's role allows. The limit covers both reading and editing, and it comes from the roles already set up in Darwinbox.